Dxdocs is the connector included in Dx Reporting, the Claude marketplace plugin for DevExpress XtraReports. The plugin's listing describes it in a single line: "Connects to api.devexpress.com". Dxdocs appears under the listing's "What's included" heading, where it sits alongside the plugin's six DevExpress reporting skills and its one agent, DevExpress Report Designer Expert.